The Compliance API does not check any member's access to the Security posture page in claude.ai when it answers a call. Roles such as **Owner**, or the custom role settings **Can view** and **Can manage**, decide what a member can do on the page itself. Those page permissions play no part in how the Compliance API responds.